# Choosing which `gh` a self-hosted Claude Code session gets

Self-hosted environments, in public beta on Team and Enterprise plans, run Claude Code cloud sessions on runners that you deploy in your own network. A session can reach the GitHub API through either of two `gh` programs, and the contents of the runner image largely settle which one it has.

**Leave the GitHub CLI out if you want the built-in `gh`.** The built-in `gh` is for runners that use Anthropic-managed git, where Anthropic serves the session's git traffic and supplies the GitHub credential on its side. It requires Claude Code v2.1.287 or later in the image and supports a single command, `gh api`:

```bash
gh api repos/{owner}/{repo}/pulls -f title='Fix' -f head='my-branch' -f base='main'
```

Anthropic decides per session whether to serve it. The built-in version never appears next to an installed one: if `gh` is found on the `PATH` that Claude Code starts with, the session uses that program and gets no built-in `gh`.

**Install the GitHub CLI if you are ready to supply a token.** An installed `gh` needs a credential from you. Have the runner's wrapper script, which is where per-session credentials get minted, create a `GH_TOKEN` for each session on behalf of the session's creator, short-lived and scoped as narrowly as possible. Calls made with that token have whatever access the token grants, and they travel outside Anthropic-managed git. Your egress rules therefore have to allow `api.github.com`.

**Check whether the runner is behind a self-hosted Agent Proxy.** In that arrangement the token route has an exception: placing a `GH_TOKEN` in the session does not give `gh` access to github.com.

| Situation | Result |
|---|---|
| Anthropic-managed git, no GitHub CLI in the image | Built-in `gh`, when Anthropic serves it |
| `gh` on the starting `PATH` | Your `gh`, with a per-session `GH_TOKEN` |
| Self-hosted Agent Proxy | `GH_TOKEN` doesn't open github.com to `gh` |